**A tag key switched to Any value**

**Any value** is one of two settings for a project tag key, the other being **Predefined values only**. When a key is switched to **Any value**, its existing list of values is kept. The Claude Admin API, in which project tags are a beta feature, does not return that list. Values that are archived on the list continue to be refused despite the switch.